**Troubleshooting: a Get Skill Version request to the Claude API fails**

*Symptom:* A call to the Claude API endpoint that retrieves one skill version, `GET /v1/skills/{skill_id}/versions/{version}`, returns an error instead of the version.

*First check: the error code in the body.* The endpoint has two specific error codes, and both arrive with HTTP status 400:

- `claude_code_key_creator_not_member`
- `organization_on_hold`

Because they share a status, the status line cannot tell them apart. Open the response body and read `error.details.error_code`, the field that holds the specific code. Log that value alongside the status.

*Second check: general errors.* These two codes are not the only possible failures. Like every method in the Claude API, Get Skill Version can also return the general HTTP errors, so a failure that matches neither code can still be a normal API error.

*Third check: the form of the `version` segment.* What counts as a valid reference to a version depends on whether a beta header is sent. Without the `skills-2025-10-02` beta header, `version` takes a version ID, or the word `latest` for the skill's most recent version. With that header, versions are addressed by Unix epoch timestamp instead, for example "1759178010641129". If one part of your code adds the beta header and another part supplies version IDs, the two disagree about how a version is named. Make the identifier match the header that the request actually carries.